**What Claude Code's `/copy` command can do**

`/copy` in Claude Code puts Claude's output on the clipboard, and it can take a single code block instead of the entire response. The command also saves whatever it copied to a file and prints that file's path. The file serves as a fallback for cases where the clipboard write doesn't reach your terminal, for example when you are working over SSH.